**Finishing setup of a new Claude for Government tenant**

While a Claude for Government tenant is still incomplete, the tenant admin portal shows a banner labeled **Resume setup** just above its navigation. Following that banner leads the tenant administrator into a step-by-step guide for getting the new tenant ready, called the setup wizard. Once setup is fully done, the banner no longer appears.